**Self-test with answers: Workload Identity Federation on the Claude API**

Workload Identity Federation exchanges a JWT from your identity provider for a short-lived Anthropic token tied to a service account, a non-human identity in your organization.

**1. Name four places a workload commonly finds its JWT. Which claims identify what?**
The GitHub Actions OIDC endpoint, the Azure Instance Metadata Service (IMDS), the Google Cloud metadata server, and a Kubernetes projected service-account token. The provider is identified by `iss`, and the workload by `sub` and other claims.

**2. A team uses SPIFFE. Which option does it pick in the Claude Console's Connect workload wizard?**
**Custom OIDC**. Tiles that prefill the issuer URL pattern and supported match fields exist for GitHub Actions, AWS, Google Cloud, Microsoft Entra ID, and Kubernetes.

**3. What does a passing Verify issuer step show?**
That Anthropic can fetch and parse the JWKS (the provider's public signing keys) from the entered URLs. The step is an optional dry run that happens before the wizard creates anything.

**4. Call `claude-opus-5-6` from the Anthropic Python SDK with explicit federated credentials.**

```python
from anthropic import Anthropic, WorkloadIdentityCredentials, IdentityTokenFile

credentials = WorkloadIdentityCredentials(
    identity_token_provider=IdentityTokenFile(
        "/var/run/secrets/anthropic.com/token"
    ),
    federation_rule_id="fdrl_...",
    organization_id="00000000-0000-0000-0000-000000000000",
    service_account_id="svac_...",
    workspace_id="wrkspc_...",
)
client = Anthropic(credentials=credentials)

message = client.messages.create(
    model="claude-opus-5-6",
    max_tokens=1024,
    messages=[{"role": "user", "content": "Hello, Claude"}],
)
```

**5. What changes for production?**
The recommended form is `Anthropic()` with no arguments, which reads environment variables or the active profile. Deploy the same image to every environment and inject `ANTHROPIC_FEDERATION_RULE_ID`, `ANTHROPIC_ORGANIZATION_ID`, `ANTHROPIC_SERVICE_ACCOUNT_ID`, `ANTHROPIC_WORKSPACE_ID`, and `ANTHROPIC_IDENTITY_TOKEN_FILE`. Keep `ANTHROPIC_API_KEY` unset, because it silently overrides those variables.